An operations lead is wiring a scheduled reporting job to the Claude API and wonders whose identity it will run under. She had assumed she could point it at a colleague's personal account.

The answer lies in the `target` parameter of a federation rule, the rule that exchanges an external identity token for an Anthropic access token. `target` is the identity that tokens minted via the rule act as. When creating a rule with the beta endpoint `POST /v1/organizations/federation_rules`, it is currently always a `service_account` target, and that service account must already exist in the organization:

```json
"target": {
  "service_account_id": "svac_01SDCCSbTxrXDpWc1phhtcfK",
  "type": "service_account"
}
```

Her code that reads a returned rule should check the target's `type` before reading its other fields. Tokens from a rule whose target `type` is `service_account` act as that service account.